`extends` adds no nesting level to the JSON that Claude structured outputs returns. When the Claude Java SDK derives a schema from a subclass, the inherited fields and the subclass's own fields are placed side by side in a single object.

```java
static class Base {
    public String a;
}

static class Derived extends Base {
    public String b;
}
```

A schema derived from `Derived` therefore gives flat output, with no key standing for `Base`:

```json
{
  "a": "hello",
  "b": "world"
}
```